A birdwatching log is registered with Claude as a public client, one of the two client types. Its developer is stuck on a sample from another project that builds a signed credential for every token call, and can't tell whether this app needs the same step.

It doesn't. When signing in with Claude (currently a beta), a public client sends no client assertion. Out of all the client authentication parameters, it sends `client_id` and nothing else, so the signing code can be dropped.

Being public doesn't narrow the choice of how a login starts. The app can use a standard authorization request, with parameters in the query string of `https://auth.claude.com/oauth/authorize`, or a pushed authorization request, with parameters in a body sent to `https://auth.claude.com/v1/oauth/par`. All four sign-in scopes are available to it as well.